**Slack linked the account from the wrong browser session**

Tomás teaches evening classes and also works days at a logistics firm, and he has a Claude account in each organization. Last night he used the school account in his browser. This morning, in the firm's Slack, he selects **Connect Claude account** and gets told the workspace is "connected to a different Claude organization", although his work account is in the right one.

The cause is how Claude Tag, the Claude app in Slack, handles account connection: the flow uses whichever Claude account the browser is already signed in to, which may not be the account you meant to connect. Tomás's browser supplied the school account. He should sign out at claude.ai first, select **Connect Claude account** again, and sign in with the account from the organization the firm's workspace is paired with.